Two people can open the Configure page of the same Slack channel in Claude Tag and find different cards. One sees a card for choosing the default model under **General**, plus cards for repositories and access bundles under **Tools and access**. The other, a member with no special role, sees none of those cards. The difference is the channel manager role, an Enterprise plan feature that delegates a channel's setup to a non-Owner: the first person was assigned this channel as its channel manager.